A blanket run instruction, such as "always use a workflow run", is a mistake in the `system` prompt of a Claude Managed Agents (beta) agent with dynamic workflows on. A run puts multiple agents to work, and each of them uses tokens. Under a blanket rule, a small task that the agent could finish alone would pay for those agents too. The prompt should instead keep runs to the tasks that need them, such as work with many pieces.